**My plan for a Claude Managed Agents job: 80 log files, one roster delegate per file, everything running simultaneously. Will that fly?**

Not with a roster. A session holds at most 25 child threads at once, and each roster agent works in its own thread, so 80 files would have to go through in batches. Any task with more pieces than those 25 threads can hold calls for a dynamic workflow run instead: the agent writes a program that runs many agents in phases, the server executes it in the background, and the pieces finish without batching.

Enable it with `multiagent={"type": "multiagent_20261001", "workflows": {"type": "enabled"}}` in Python, and tell the agent in its `system` prompt that large sets of files call for a run. Set a session budget too, since every agent in a run uses tokens. This beta type isn't available on Amazon Bedrock.